# Comparing identifiers in `anthropic_beta_claude_tag_slack_channel`

The `anthropic_beta_claude_tag_slack_channel` data source in the Anthropic Terraform provider describes a Slack channel set up for Claude Tag. It returns two families of identifiers with similar field names. Slack's own identifiers start with `C`, `G` or `T`. The other identifiers start with `slch_` for a channel or `slws_` for a workspace. Many of them appear inside `sources`, the read-only block that names the settings level each setting's value comes from.

| Field | What it identifies | Prefix |
|---|---|---|
| `slack.channel_id` | The channel, as Slack identifies it | `C` or `G`, such as `C0456EFGH` |
| `slack.workspace_id` | The workspace the channel is in, as Slack identifies it | `T`, such as `T0123ABCD` |
| `sources.enabled.slack_channel.slack_channel_id` | The channel | `slch_` |
| `sources.environment_id.slack_channel.slack_channel_id` | The channel | `slch_` |
| `sources.enabled.slack_parent_channel.slack_channel_id` | The parent channel | `slch_` |
| `sources.enabled.slack_workspace.slack_workspace_id` | The workspace | `slws_` |
| `sources.enabled.slack_grid_channel.slack.channel_id` | The channel under another workspace, as Slack identifies it | `C` or `G` |
| `sources.enabled.slack_grid_channel.slack.workspace_id` | The workspace that channel is in, as Slack identifies it | `T` |

Every field in the table is read-only. Slack's own identifiers sit in blocks named `slack`: the top-level one covers the channel being read, and the one nested in `slack_grid_channel` covers the channel under another workspace. That nested `slack` block appears under `sources.environment_id` as well as under `sources.enabled`.

The word "slack" in a field name does not make the value Slack's own. A `slack_channel_id` under the `slack_channel` or `slack_parent_channel` level starts with `slch_`, and the `slack_workspace_id` under the `slack_workspace` level starts with `slws_`. The parent channel level uses the same field name as the channel level, so the enclosing attribute shows which channel is meant.